Dropping a turn by changing parameters is not possible in Go. Other SDKs for the Claude API let a state change cancel the beta tool runner's automatic append, the step that records the assistant message and tool results in the history. The Go SDK's runner performs that step no matter what the loop modifies. A change still has an effect on what is sent: a value set after one `NextMessage(ctx)` call and before the next is used in the upcoming API request. Such changes are made on the public `runner.Params` field.

```go
// The append still happens; the new limit applies to the next iteration.
runner.Params.MaxTokens = 2048
```